MCP tunnels, according to Anthropic, let agents reach an organization's internal systems while those services stay within the enterprise boundary. The feature connects Claude to MCP servers that live inside a private network, with no inbound ports opened and no exposure to the public internet. Anthropic described this benefit when it announced MCP tunnels as a research preview on May 19, 2026.